A developer of a real estate CRM assistant wants new tools to appear mid-conversation. Her homemade approach pastes a tool's description into the system prompt whenever a user's question seems to need it, then rebuilds the prompt.

The Claude API's tool search tool, available on Claude 4.5 and later models, brings tools in by a different route. Tools marked `defer_loading: true` are left out of the system-prompt prefix. Once Claude discovers one through a search, the API appends a `tool_reference` block inline in the conversation. That block is a pointer naming the tool:

```json
{ "type": "tool_reference", "tool_name": "get_weather" }
```

Before passing it to Claude, the API expands the pointer into the full tool definition. The developer can drop her prompt-editing code. She sends the search tool and all definitions in `tools` on each request, with the occasional ones deferred.